`gcloud iam service-accounts describe`, run with `--format='value(uniqueId)'`, prints the numeric unique ID of a Google service account. On Claude Platform, that number goes into `claims.sub` in the `match` block of a federation rule, the Workload Identity Federation record that determines which Google identity tokens may be exchanged for Claude API access. Replace the sample address with the email of the account attached to the workload:

```bash
gcloud iam service-accounts describe inference-worker@my-project.iam.gserviceaccount.com --format='value(uniqueId)'
```